**Q: I'm mirroring Claude Code's permission dialog in my own UI by rendering `permission_suggestions` from the `PermissionRequest` hook input. That array is the list of buttons the user sees, right?**

It isn't an exact list. The array holds permission updates that Claude Code suggests, but each permission dialog builds its own options. Some dialogs, such as the one for file edits, don't read the array at all and derive options from the request itself.

A dialog that does read it can still differ in both directions. It can withhold an option whose suggestion stays in the array, for example when `allowManagedPermissionRulesOnly` hides rule-saving options. It can also offer options with no suggestion entry, such as **Yes, and switch to auto mode**, which changes the permission mode directly instead of through a permission update.